# Worked Example: A Co-host Looks Up a Zoom Breakout Room and Joins It

Suppose a Windows app built on the Zoom Meeting SDK lets a co-host see every breakout room and drop into one. According to the breakout rooms example in the Zoom plugin for Claude, co-hosts typically receive the Assistant role (`IBOAssistant`), which can join any room. That call needs a room ID, and the Data role (`IBOData`) supplies the IDs.

**List the rooms.** `GetBOMeetingIDList()` yields an `IList<const zchar_t*>*`. A null result is handled as having no rooms, and every `IBOMeeting*` from `GetBOMeetingByID` is null-checked.

```cpp
IList<const zchar_t*>* roomIds = data->GetBOMeetingIDList();
if (!roomIds) return;

for (int i = 0; i < roomIds->GetCount(); i++) {
    const zchar_t* roomId = roomIds->GetItem(i);
    IBOMeeting* room = data->GetBOMeetingByID(roomId);
    if (room) {
        std::wcout << L"  Room: " << room->GetBOName() << std::endl;
    }
}
```

**Show who is inside.** `room->GetBOUserList()` returns user IDs. For each one, the status comes from the room and the name comes from the Data interface:

```cpp
BO_USER_STATUS status = room->GetBOUserStatus(userId);
std::wcout << data->GetBOUserName(userId) << std::endl;
```

**Join and leave.** `assistant->JoinBO(roomId)` enters the chosen room and `assistant->LeaveBO()` exits the current one. Each returns a bool for success.

**Keep the display current.** The app implements `IBODataEvent` in a class such as `BODataEventListener` and registers it with `data->SetEvent(new BODataEventListener())`. It can redraw one room on `onBOInfoUpdated(const zchar_t* strBOID)`, the whole list on `OnBOListInfoUpdated()` (spelled with a capital O), and the unassigned users on `onUnAssignedUserUpdated()`.